**A five-second limit on a slower request: the outcome in Python**

Consider a non-streaming call to the Claude API that needs longer than the five seconds allowed here.

```python
client.with_options(timeout=5.0).messages.create(
    max_tokens=1024,
    messages=[{"role": "user", "content": "Hello, Claude"}],
    model="claude-opus-5-6",
)
```

The Anthropic Python SDK closes the connection before any response arrives and sends the request again. With default settings a timed-out request gets two retries, which makes three attempts in all. The exception class that the SDK raises on timeout is `APITimeoutError`.